**Troubleshooting: things that look different after updating to Claude Code 2.1.280**

Each symptom below traces to a deliberate change in Claude Code 2.1.280 (September 22, 2026).

**My saved effort level is ignored on Opus 5.5.** The release stopped levels saved before `/effort` became per-model from carrying over to newly released models such as Claude Opus 5.5. Such a model starts at its default until you pick a level.

**Effort on Opus 4.7, Opus 4.8 or Fable 5 differs from before.** These three models stopped holding their launch-default effort over `/effort` in `-p` or the Agent SDK, over a project, managed or `--settings` `effortLevel`, and over a per-model level. Check what those places specify.

**`ctrl+l` or `cmd+k` no longer clears the transcript view in fullscreen mode.** Clearing had been added in 2.1.260, and 2.1.280 reverted it. The keys went back to redrawing the screen.

**A plugin marketplace stopped loading, or can't be added.** Look at its name. Marketplaces whose name imitates a reserved marketplace name began to be refused when added, and ones already added stopped loading.

**My `PermissionRequest` hook shows an error.** Check the hook's type. An agent-type hook stopped running on `PermissionRequest`, because its answer could never allow or deny the request. The error points to command or http hooks, so rewrite it as one of those.

**The Routines switch isn't where it used to be.** For Claude Code on the web, the admin on/off setting for Routines moved to Admin settings → Capabilities → Remote sessions. The Claude Code admin page gained a link to it.